Lena, a startup's technical cofounder, knows her organization has some money left for Claude this month. She is puzzled, then, when Claude skips a pull request with a comment saying the remainder "is too low to start another review".

A balance above zero isn't always enough for Code Review in Claude Code. In a comment beginning with "⚠️ Code review skipped", that phrase means what's left of the budget or balance is less than the expected cost of one review, so the review was skipped. The remedy sits with an Owner, who can raise the limit or add usage credits. With the budget restored, Lena or a teammate with write access posts `@claude review` on the pull request to get the review.